**If I use an incognito chat, will it show up in Claude's monthly recap?**

Incognito chats are meant to stay out of it. The monthly recap (the Reflect page in Claude's Settings, which summarizes how you've been using Claude) is designed to leave out three kinds of conversations:

- Incognito chats
- Conversations that use a health integration, such as Apple Health or Health Connect
- Conversations that used your linked accounts in Personal Finance, including the titles of those conversations

One thing is still tracked: the time you have Claude open during left-out conversations and sessions is recorded. The recap is offered on Free, Pro, Max and Ultra plans, and it appears only when memory is on.